Before leaving for a long meeting, a backend developer named Olu notices Claude Code asking whether to keep going at extra cost. Will the question still be there when he gets back?

This is the mid-session Fable usage-credits prompt, which asks for consent to continue on a Claude Fable model using usage credits instead of the plan's included limits. Normally it waits until it is answered. In four kinds of session it can instead close at the `dialogExpiry` deadline, which is five minutes by default:

- a session with Remote Control connected
- a split-pane teammate session
- a background session
- a session in an Agent SDK application such as VS Code

In a plain interactive terminal session that fits none of these, Olu can answer after the meeting. If he works in VS Code, the prompt may be closed by then, so he should answer before leaving.